**The `multiagent` block for a single-worker orchestrator**

The `multiagent` parameter of `client.beta.agents.create` turns a Claude Managed Agents (beta) agent into an orchestrator that can delegate. The Python configuration below lists one previously created worker agent in `predefined_agents` and disables both `inline_agents` and `workflows`, so that worker is the only delegation target. The call passes no `tools`.

```python
import anthropic

client = anthropic.Anthropic()
BETAS = ["managed-agents-2026-04-01"]

# worker: an agent created earlier with client.beta.agents.create
orchestrator = client.beta.agents.create(
    name="search-orchestrator",
    model="claude-fable-5-1",
    multiagent={
        "type": "multiagent_20261001",
        "subagents": {
            "type": "enabled",
            "inline_agents": {"type": "disabled"},
            "predefined_agents": [{"type": "agent", "id": worker.id}],
        },
        "workflows": {"type": "disabled"},
    },
    system="Break the question into sub-questions and delegate each via create_agent.",
    betas=BETAS,
)
```